Attention's Claude-based sales platform serves sales leaders and individual contributors in different ways. Leaders can ask complex questions such as "Generate a report on why we lost deals to Competitor X last quarter", or they can configure automated triggers that surface churn risk before a customer is lost. For individual contributors, Claude analyzes call transcripts to fill CRM fields in Salesforce or HubSpot. It then drafts follow-up emails that reference specific pain points raised in the conversation.